# Code review: parsing Claude Desktop deployment configuration activities

This Python function handles `claude_desktop_deployment_configuration_updated` items from the Compliance API feed (`GET /v1/compliance/activities`). The activity is recorded when an administrator creates or replaces the configuration that tells members' Claude Desktop apps which inference provider to use and which desktop policies apply.

```python
PROVIDERS = {"bedrock", "foundry", "vertex"}

def review(activity):
    assert activity["provider"] in PROVIDERS
    for change in activity["endpoint_changes"]:
        if change["host"] == change["previous_host"]:
            continue
        if change["host"] == "":
            print("removed", change["setting"])
        print(change["setting"].split(".")[-1], change["host"])
```

**Provider set.** It is incomplete. `provider`, the provider selected after the update, can also be `"gateway"`, `"mantle"` or `"unspecified"`.

**Array access.** `endpoint_changes` is optional, so use `activity.get("endpoint_changes", [])`.

**Skipping equal hosts.** This drops real changes. The two fields match when another part of the URL, such as a tenant path, changed. They hold only a lower-case host name or IP literal, plus the port when it is not 443.

**Empty host.** "Removed" is one reading, and a value with no recognisable host name is the other. Likewise, an empty `previous_host` means either that the setting was unset or that no host name was recognisable.

**Splitting the path.** Print `setting` whole. Its forms are `inference.baseUrl`, `inference.credential.ssoStartUrl`, `inference.credential.oidc.issuer` (or `.authorizationUrl`, `.tokenUrl`, `.resource`), `otlp.endpoint`, `banner.linkUrl`, `mcp.managedServers["<server name>"].url` and `group_settings["<group id>"].banner.linkUrl`. Keeping only the last segment merges the organization-wide banner link with a group's link, and it discards the bracketed, JSON-quoted name that identifies a list element.

**Coverage.** The loop never sees host lists that are not URLs. Read `local_execution_settings_changed` for the workspace egress allowlist. Extra sign-in redirect referrer hosts are not reported.